**Why a saved approval link stops working**

Suppose that your product prepares an approval link at 14:00 and the customer opens it at 14:15. In linked billing, the beta feature of Claude Platform OAuth, that customer sees an error on the approval page and never gets redirected to you. A link that was already used once fails in the same way. The cause in both situations is the `request_uri` behind the link, whose life ends 10 minutes after you create it or after a single use.